A security architect is comparing two product ideas, one at Anthropic's Red Team Access tier and one at Specialized Access, and has started two separate control spreadsheets.

One template covers both. In the access tier summary of the Anthropic Cyber Defender Program Requirements (version 1.0, effective November 16, 2026, for organizations approved through the Cyber Verification Program), Constrained Offerings, meaning constrained products, carry the same list at both tiers. Each needs customer data kept separate, vulnerability management, misuse logging and monitoring, a fallback if model access is suspended, a pen test before general availability, a written threat model, and a formal review plus any added written requirements. The difference is that the review covers productizing with that tier's own capability, either Red Team Access or Specialized Access. The table is only a summary, and the added requirements that Anthropic sends in writing depend on the product.